**Q: Is `/claude-api latency-optimize` guaranteed to come back with something to change? I need to set expectations with my team.**

There's no such guarantee, and it's best to tell them up front. One of the fixed ground rules of this claude-api skill workflow is to report "no changes recommended" when that is what the findings show. It counts as a real result.

A second null outcome has the same standing. When a change is timed beside your current Claude API setup and the difference is inside the noise, the workflow says "can't tell". A recommendation as a win requires your eval to show that quality held and a measurement to show that the wait fell on your workload.